A user need can be messy, while AI works from an instruction precise enough to act on. Product people, engineers and makers who take AI Fluency for Builders on Claude Academy learn a method for getting from the first to the second, as part of putting the Description competency to work. The course calls this method the Description Chain.